**Letting members with custom roles use Remote Control and scheduled tasks**

An Owner may turn on cloud features after the unified HIPAA configuration is applied to a Claude Enterprise organization, yet members who hold custom roles still need matching permissions. Giving such a member only **Claude Code remote control** is not enough for Remote Control, because the cloud sessions permission is required alongside it. Neither of those covers scheduled tasks, which carry a distinct permission. If the organization uses custom roles, all of these are added on the page at Organization settings > Roles.